`files-api-2025-04-14` is the older beta header for the Claude API's Files API. The Files API is out of beta, so TypeScript code on `@anthropic-ai/sdk` 0.119.0 or later leaves the header off and calls `list`, `retrieveMetadata`, `delete` and `download` on `client.files`. Amazon Bedrock and Google Vertex AI do not offer the Files API.

```typescript
import Anthropic from "@anthropic-ai/sdk";

const client = new Anthropic();
await client.files.delete("file_011CNha8iCJcU1wXNR6q4V8w");
```